**Q: Big jobs in Claude Desktop got pricier and we're hitting rate limits. Did something change with parallel subagents? How do I cap them?**

Yes. On third-party deployments, Claude Desktop v19.39161.1 (December 17, 2026) raised the number of subagents a session can run at once from 20 to 64, or 32 with 4 GB of memory or less. Large jobs can therefore cost more or hit rate limits.

Set your own limit with `CLAUDE_CODE_MAX_CONCURRENT_SUBAGENTS` under `env` in Claude Code's managed settings. This example uses the old limit:

```json
{
  "env": { "CLAUDE_CODE_MAX_CONCURRENT_SUBAGENTS": "20" },
  "parentSettingsBehavior": "merge"
}
```

Include `parentSettingsBehavior` set to `"merge"` if this is your first managed setting, to keep Desktop's policy. On Windows, if people use WSL sessions, also set `disableWslSessions` to `false` in machine policy.